Nothing about the output changed, yet it passed on the first scoring run and failed on the second. In an eval of a Claude API application, that outcome means the scoring step adds noise of its own, beyond whatever variation comes from the model. The amount needs to be measured and reported. This extra noise is called grader variance.